Missing availability, performance or quality is never filled in as 1.0 by the morning-plant-pulse skill of Anthropic's Claude for Manufacturing plugin. Such an OEE (overall equipment effectiveness) component shows as not computable, with `why_not` giving the reason. A part whose units conflict gets no variance and the label `not comparable, unit conflict`; the other labels are `comparable`, `held out` and `no output recorded`. An unresolved duplicate in a part's output removes that day from the part's day, Monday-to-Sunday week-to-date and 1st-to-the-day month totals. The data sits under `today` and `periods` in `pulse_model.json`.